No listed delegates and no advisor model: a Claude Managed Agents (beta) agent in that state can still fan a large review out across many agents. It writes a dynamic workflow, a program that the server runs in the background, and the workflow defines its own agents for the job. This holds as long as `workflows.inline_agents` stays at its enabled default. Adding a roster or an advisor later does not conflict with workflows, since all three can sit in one `multiagent_20261001` block. That type is unavailable on Amazon Bedrock.